# Support Thread: "Web Fetch Skips the Export Link My Tool Returns"

**Developer:** My app uses the Messages API with `claude-sonnet-5-5` and the web fetch tool, which reads pages and PDFs from URLs. One of my client tools, which my own code runs, returns an export link with an API key in the query string. The link never gets fetched. Aren't tool results an accepted source of URLs?

**Answer:** They are. Web fetch accepts a URL that has already appeared in the conversation in one of three places: a user message, a client-side tool result, or an earlier web search or web fetch result. A URL found only in Claude's own output is excluded. Your link passes that test, unless `url_sources` has been set to stop client-side tool results from counting.

A second rule is the likely obstacle. A URL that appears to contain a credential, such as an API key or a password, cannot be fetched unless that credential also appears in the system prompt or in the text of a user message. Your key shows up only in a tool result, so the exception does not apply.

**Developer:** So these two rules make the tool safe against leaks?

**Answer:** They reduce the risk of data exfiltration, but residual risk remains, and the tool should run only in trusted environments or on non-sensitive data. If exfiltration is a concern, there are four options:

- Disable web fetch entirely.
- Restrict it to known safe domains with `allowed_domains`.
- Limit the number of fetches in a turn with `max_uses`. Under Resumable Messages, a beta feature, a turn resumed with a resumption token can exceed that limit.
- Use `url_sources` to drop client-side tool results as a source. In your app, that would also rule out links that appear only in your export tool's results.